Multi-Region keys are rejected by Anthropic when you add an AWS KMS key for a workspace on Claude Platform on AWS, so the key has to be created as a Single-Region key. The other required choices are Symmetric for the key type, Encrypt and decrypt for the key usage, and KMS as the origin of the key material. Regionality and key material origin both sit under **Advanced options** in the AWS KMS console. A key built with these four values matches the configuration required for CMEK, short for customer-managed encryption keys.